A developer at a parcel delivery company routes incoming text messages into three bins: address change, missed delivery and other. Each message is one line, and she wants the label back as quickly as possible. A colleague wonders whether the same setup could also handle rescheduling a route across several depots.

Claude Platform lets a Messages API request turn off thinking, the reasoning Claude does before it responds. Claude then answers with no reasoning first, which saves time and tokens on short, routine work such as the message sorting. The cost is lower quality on tasks with several steps, so the route rescheduling is a poor match. On models that allow it, she sets `thinking.type` to the value the model accepts, for example `"disabled"` on Claude Haiku 5.5 at `high` effort or lower. Lowering effort is still the better thing to try first.